`created_at`, `actor.ip_address` and `actor.user_agent` on a Compliance API `Activity` object each join against events in a SIEM (security information and event management system) such as Splunk, Datadog, Microsoft Sentinel or Cribl. `created_at` supports time-window correlation across any source. `actor.ip_address` matches network, VPN and endpoint logs. `actor.user_agent` matches endpoint and device inventory and shows the client app that made the request. Read `actor.type` first, since some actor types, such as `anthropic_actor` and `scim_directory_sync_actor`, lack both actor fields.